**Our support bot relays customer chat to a Claude Managed Agents session, and one custom tool issues refunds that we can't reverse. Which permission setting fits?**

Set that tool's `permission_policy` to `always_ask`. It is the recommended value in three situations: a person must approve the call, the tool's effects can't be undone, or relayed end-user text alone should not make the tool run. Your refund tool matches at least the second, and the third too if a customer's message shouldn't be enough to trigger a payout.

```json
"permission_policy": { "type": "always_ask" }
```

The field sits beside `input_schema` in the tool's definition. When a call's `evaluated_permission` is `ask`, your application sends a `user.tool_confirmation` and runs the tool only after approving.